# Code review: model and authentication work on an old `Anthropic.Foundry` version

**Pull request summary:** a C# service that uses the Foundry package of the Anthropic C# SDK, `Anthropic.Foundry`, pinned at version 0.2.0, is to start calling `claude-fable-5`, adopt Workload Identity Federation and add hand-written fallback logic for refusals.

**Comment 1, on the pinned version.** Version 0.2.0 dates from 2025-12-10. Its release notes listed only the Foundry client and extra client methods for positional parameters, the same entries given for 0.1.0 on 2025-12-01. The features this change relies on came months later.

**Comment 2, on the model.** Support for `claude-fable-5` was added in 0.7.0 on 2026-06-09, in the same release as `claude-mythos-5`. Please raise the package version before switching models.

**Comment 3, on authentication.** Workload Identity Federation reached the client in 0.6.0, released on 2026-05-05. Interactive OAuth and auth profiles were part of that release too, in case either fits the service better.

**Comment 4, on the custom fallback logic.** Before we maintain our own, compare it with what 0.7.0 delivered. That release added support for server-side fallbacks on refusal. It also added a client-side fallbacks middleware, meant for API providers that do not support fallbacks on the server. Please find out which case applies to our provider and say in the description why the matching built-in option is or is not enough.

**Verdict:** changes requested. Of the releases named above, 0.7.0 is the latest, and it is the one that introduced the model support.